Event deltas depend on timing in Claude Managed Agents (beta). These live text previews reach an opted-in connection only if it was open when the model request started. A later connection receives none for that in-flight event, and nothing lets a client re-request them. The Python SDK pattern opens the stream before sending the message:

```python
with client.beta.sessions.events.stream(
    session.id, event_deltas=["agent.message"]
) as stream:
    client.beta.sessions.events.send(
        session.id,
        events=[
            {
                "type": "user.message",
                "content": [
                    {"type": "text", "text": "Describe the repo in one sentence."}
                ],
            },
        ],
    )
```